**Fable, Mythos and Haiku IDs covered by Anthropic SDK tracing**

OpenTelemetry tracing through the Anthropic SDK lists nine supported models across the Fable, Mythos and Haiku families:

| Family | Model IDs |
|---|---|
| Fable | `claude-fable-5-2`, `claude-fable-5-1`, `claude-fable-5` |
| Mythos | `claude-mythos-5-2`, `claude-mythos-5-1`, `claude-mythos-5`, `claude-mythos-preview` |
| Haiku | `claude-haiku-5-5`, `claude-haiku-4-5-20251001` |

The feature is stable and lets the SDK emit a span per request and per tool use run by the tool runner.